**Q: If the factors look good for our name, the ip-legal clearance skill will tell us it isn't confusingly similar to anything, won't it? That's what marketing is hoping to hear.**

It is instructed not to. The `/ip-legal:clearance` skill in Anthropic's claude-for-legal repository tells Claude never to conclude "not confusingly similar." When uncertain, Claude is to write one of two lines: "Similar marks found — confusion assessment required before adoption." or "Factors cut both ways; attorney judgment required."

The closest thing to good news is "no similar marks found in the databases searched," and that wording is allowed only if a real search was run. Without one, the output carries a statement beginning "No database search was run." The skill also says that even a "no obvious conflicts" result does not mean the mark is clear.